Three things bother a QA lead at a travel booking company in a single week. Some tests pass and fail unpredictably and need regular attention, a build broke this morning, and a colleague has a one-off cleanup request. He asks whether each needs a different tool.

Chunk, CircleCI's autonomous maintenance agent built with Claude, accepts tasks in three ways that match these cases. Tasks can trigger automatically, such as periodic runs to fix flaky tests. They can be user-initiated, such as when someone asks for a failed build to be fixed. They can also come as ad-hoc prompts through Chunk's chat interface. Chunk works as a closed loop, in which a natural language task goes in and a validated pull request comes out.